**How to run a Claude API message thread by hand in Python**

A message thread is a beta feature of the Messages API that keeps a conversation on the server briefly, so later requests carry only new messages. It is in beta on the Claude API, Claude Platform on AWS, Claude Models on Google Cloud (Anthropic managed), and Microsoft Foundry. The SDK's thread helper is optional. You can set the `thread` field yourself in cURL, the CLI, or a normal SDK call, as long as each request sends the `message-threads-2026-08-12` beta header.

**Step 1: create the thread.** Send the whole conversation so far.

```python
client = anthropic.Anthropic()

first = client.beta.messages.create(
    model="claude-opus-5-6",
    max_tokens=1024,
    cache_control={"type": "ephemeral"},
    system="You help people plan vegetable gardens.",
    messages=[{"role": "user", "content": "I have a small sunny plot."}],
    thread={"type": "create"},
    betas=["message-threads-2026-08-12"],
)
```

This is the only request that may include `system` and `tools`, along with any `cache_control` breakpoints placed on them.

**Step 2: continue it.** Point at the previous response's `id`.

```python
second = client.beta.messages.create(
    model="claude-opus-5-6",
    max_tokens=1024,
    cache_control={"type": "ephemeral"},
    messages=[{"role": "user", "content": "What should I plant first?"}],
    thread={"type": "continue", "previous_message_id": first.id},
    betas=["message-threads-2026-08-12"],
)
```

The model, `max_tokens`, and `betas` appear again, while `system` is gone. Including `system` or `tools` here produces a 400 error, and setting them to `null` fails the same way.

The `messages` list holds only what is new since `first`. It normally opens with a `user` message: either the person's next turn, as here, or `tool_result` blocks replying to a `tool_use` in the previous response.

**About caching.** The top-level `cache_control` on both calls requests prompt caching for each turn. A very short exchange may cache nothing, because caching starts only when the full conversation, counted together with `system` and `tools`, reaches the minimum cacheable length.